`ant profile set <key> <value> --profile <name>` writes one config key on a profile of `ant`, the Anthropic CLI for the Claude API. A profile is a saved login plus its settings, and editable keys include `workspace_id`, `base_url` and `organization_id`. The command works only on a profile that already exists and never creates one; `ant auth login --profile <name>` handles creation. Credentials issued before the edit are not rebound by it.

```sh
ant profile set workspace_id wrkspc_01... --profile <name>
```